**A suggestion to ignore when a required sandbox is missing on an SSH host**

Turning off the sandbox requirement is not the repair for a Claude Desktop SSH remote session in which Claude Code exits at startup for lack of a required sandbox. The error details may nevertheless propose exactly that change, and an administrator should leave the proposal alone, since acting on it removes the requirement rather than supplying a sandbox. The line to disregard in those details reads `Set sandbox.failIfUnavailable=false to allow unsandboxed execution`.